Copying a Claude API sample into a project that wasn't generated by `dotnet new console` calls for a look at the `.csproj` first. Samples for the Anthropic C# SDK often omit `using System...;` lines, counting on a project setting that the console template enables. Where the setting is absent, the code needs explicit `using` lines for what it uses from `System.Linq`, `System.Collections.Generic`, `System.Threading.Tasks` and `System.IO`. The setting is `ImplicitUsings`, and it appears in the project file as:

```xml
<ImplicitUsings>enable</ImplicitUsings>
```